A team that adds Claude to its incident channel keeps its own severity levels, its own incident command and its own way of communicating with stakeholders. Claude does not take charge of incidents or address stakeholders outside the channel; the standing policy file `ONCALL.md` simply links to the process already in place. This boundary is deliberate, since Anthropic's On-Call Kit is not meant to serve as an incident-management framework.